Under 50 characters for the subject line and just one primary call to action (CTA) per message are two of the limits for an email newsletter. Between them sit preview text that adds to the subject line instead of echoing it, a header/hero with a one-line value statement, and 2-3 content blocks made scannable by bold intro sentences. An unsubscribe link, company info and social links go in the footer. Anthropic's marketing plugin gives this layout in its `content-creation` skill.